**Signing in again doesn't fix the 404**

Three fresh CLI sign-ins later, a developer at a fitness-coaching app still got a 404 error when fetching a message that Anthropic had flagged. The app had sent that request to Claude with a user profile.

The sign-in was fine. On Claude Platform, the beta Safety Cases API lets an access token (scope `flagged_messages:read`) read messages listed in a Safety Case, which is Anthropic's request that an organization investigate flagged traffic. A message sent with a user profile is an exception: an access token can't read it, and the request returns 404.

Anthropic delivers that message another way. It writes the message's Transcript file to the workspace's Case bucket, provided the workspace has one. The developer stops retrying the token read and opens the Transcript file in the bucket.